**Q: First time doing anything like this. What should I have on hand before hooking Claude Code up to Claude on Google Cloud (Google managed)?**

Gather three things. You need a Google Cloud project that has billing switched on, along with its project ID, which you'll substitute into the setup commands wherever they show `YOUR-PROJECT-ID` or `PROJECT_ID`. You need the gcloud CLI, which is Google Cloud's command-line tool. And Claude Code itself has to be installed. An Anthropic API key isn't on the list, since this service signs you in with Google Cloud credentials.